**How a secret can end up in the orchestrator's log**

A secret printed by a provisioning script can land in the log of the orchestrator that boots on-demand runners for a Claude Code self-hosted environment (a Team and Enterprise public beta). The orchestrator's log includes both standard output and standard error of the script it runs for each spawn request. That script is the `spawn-runner` hook, and neither of its two output streams should ever carry a secret.